Where a piece of returned reasoning originated can decide whether Claude gets to use it. The Claude API drops thinking blocks that a new model can't read and account-bound blocks sent from an unlinked account. It can also drop blocks whose originating account is not in good standing. All three cases fall under preserved thinking on supported Claude models.